Lucía, a data engineer, is designing a table to store snapshots of the jobs in her team's environment. Before creating columns she wants to know which field names come back for each job.

Those jobs come from the beta List Work Items endpoint of the Claude API, `GET /v1/environments/{environment_id}/work`, which returns work items in a `data` array. Anthropic's example response shows thirteen fields on a work item, filled mostly with placeholder values:

```json
{
  "id": "id",
  "acknowledged_at": "acknowledged_at",
  "created_at": "created_at",
  "data": { "id": "id", "type": "session" },
  "environment_id": "environment_id",
  "latest_heartbeat_at": "latest_heartbeat_at",
  "metadata": { "foo": "string" },
  "secret": "secret",
  "started_at": "started_at",
  "state": "queued",
  "stop_requested_at": "stop_requested_at",
  "stopped_at": "stopped_at",
  "type": "work"
}
```

Lucía names her columns after these fields and notes that `data` and `metadata` are nested objects in the example. To fetch real items from `api.anthropic.com`, she authenticates with the environment key as a bearer token, because a Claude API key is rejected.